The `supplier-escape-to-alternate-source` skill in the Claude for Manufacturing plugin builds a sourcing package for an alternate supplier after purchased material causes a defect. If it turns out that only one qualified supplier exists for the part, the skill tells Claude to flag it loudly. It treats that situation as the finding itself, one that is usually more urgent than the sourcing package in which it appeared.